Ben is an executive assistant who asks Claude about his calendar many times a day across several Slack channels. He clicks the same permission button each time and wants to answer once.

Claude Tag lets him save his answer for personal connectors, the tools he added to his own claude.ai account. The next time the prompt appears in a thread, Ben selects the **Use this choice for future requests** checkbox before he chooses **Allow** or **Allow with review**. The order matters, because the checkbox comes first.

The saved choice covers future tasks in every channel, not only the one where he saved it. From then on, Claude starts a task Ben @-mentions it for without showing the prompt. He can change the saved answer later on the **Home** tab of the Claude app in Slack.